**One credential file for both Claude Code and gcloud in GitLab CI/CD**

After the example GitLab job for Google Cloud's Agent Platform writes its Workload Identity Federation configuration to `/tmp/cred.json`, two tools use it. The gcloud CLI authenticates with `gcloud auth login --cred-file=/tmp/cred.json`, and the job then runs `gcloud config set project "$GCP_PROJECT_ID"`. Claude Code, whose GitLab CI/CD integration is in beta, receives the configuration through Application Default Credentials. The environment variable that exposes the file this way is `GOOGLE_APPLICATION_CREDENTIALS`:

```bash
export GOOGLE_APPLICATION_CREDENTIALS=/tmp/cred.json
```